A graduate student, Kwame, is reading an agent's codebase for a seminar. He wants to trace where a run begins, what manages the conversation with the model, and which files talk to outside services.

In Anthropic's Long-Horizon Coding Agent Demo, archived after being built for AWS re:Invent 2025, he should open `bedrock_entrypoint.py` first. It is the main orchestrator, and it clones the repo and starts the agent. Next comes `claude_code.py`, the agent session manager, which wraps the Claude SDK.

Supporting code sits in `src/`, split by job:

- `cloudwatch_metrics.py` handles heartbeat and metrics.
- `github_integration.py` handles GitHub API operations.
- `git_operations.py` holds the Git commit/push logic.

A question about how commits get pushed leads Kwame to `git_operations.py`, while one about heartbeats leads him to `cloudwatch_metrics.py`.